Tools that match command lines on Windows may need each Bash command from Claude Code kept in a single argument. On Pro and Max plans running v2.1.319 or later, a managed setting does this when its value is `true`, though long commands may then fail. The setting, listed among the additions in Claude Code 2.1.335 on December 3, 2026, is `disableWindowsBashCommandSplit`.